Daniel maintains the model prices in his consultancy's Claude Desktop configuration. He has kept a side spreadsheet for the rates he couldn't enter, and he wants a larger markup and more labels on usage.

For third-party (3P) deployments, Claude Desktop v20.24353.0 (2027-01-05) extended three settings. `inferenceModelPricing` gained rates for 1-hour cache writes and for long prompts. `inferenceModelPricingMultiplier` was allowed to go up to 10. `usageTags`, which was in beta, was allowed up to 64 tags.

Some of the consultancy's developers work in WSL on Windows, so the release's warning applies directly to them. Daniel must update all devices before he sets a multiplier above 1 or more than 16 tags, because older versions can then block WSL sessions.